Keeping a new retail advertising campaign from going live without the user is handled by a default state: the campaign begins paused. This is how Adspirer Retail Media Ads, a Claude marketplace plugin and retail media agent for Amazon Ads and Walmart Connect, treats new campaigns, according to its listing. Strategy also stays in the user's hands, as does approval of the moves the agent makes.